A school district's backup worker lists cloud Claude sessions and then requests each transcript. For a few session IDs the second step fails with a 404, and the developer needs to know what that status can mean before writing the error handler.

The Compliance API's remote session messages endpoint, which serves Claude Enterprise organizations, answers 404 Not Found in these situations:

- The session is `pending`.
- The session does not exist, or it has been deleted.
- The session belongs to an organization that the Compliance Access Key cannot read.

A 404 alone is therefore not proof of deletion. The worker can narrow the cause by looking at the `status` in the session's entry from `/v1/compliance/apps/sessions/remote`, verifying the ID, and confirming which organizations its key covers. Using an Admin API key is a separate failure, which returns 403 Forbidden.